A benchmarking hobbyist wrote a harness that loops over many Claude model IDs and adds `output_config.effort`, the setting for token spending, to each Messages API request. He needs to know which IDs belong in the loop.

In the Claude 4 generation, effort works on `claude-opus-4-8`, `claude-opus-4-7`, `claude-opus-4-6`, `claude-sonnet-4-6` and `claude-opus-4-5-20251101`.

The remaining supported IDs, grouped by family, are:

- Fable: `claude-fable-5`, `claude-fable-5-1`, `claude-fable-5-2`
- Mythos: `claude-mythos-preview`, `claude-mythos-5`, `claude-mythos-5-1`, `claude-mythos-5-2`
- Opus: `claude-opus-5`, `claude-opus-5-5`, `claude-opus-5-6`
- Sonnet: `claude-sonnet-5`, `claude-sonnet-5-5`, `claude-sonnet-5-6`
- Haiku: `claude-haiku-5-5`

Supporting effort doesn't mean supporting every level. If the harness also loops over levels, it should skip `xhigh` for Claude Mythos Preview, Claude Opus 4.6 and Claude Sonnet 4.6, and skip both `xhigh` and `max` for Claude Opus 4.5.